In Anthropic's claude-for-legal repository, the regulatory-legal plugin's `policy-diff` skill compares a changed regulation with a company's policies and rates each gap on a three-level scale. None means the policy already covers the requirement. Partial means the policy addresses one part of it but not another. Full means the policy either contradicts the requirement or doesn't address it. The rating appears in each requirement's comparison block and again in the Gap column of the summary table.